Two copies of `@anthropic-ai/sdk` can appear in a TypeScript project after its upgrade to 1.0.0, the release for Claude API version `2026-10-21`. The extra, older copy is installed for a companion package still on a pre-v1 release, which requires an SDK version below 1. Upgrading the companion to v1 together with the main SDK avoids the duplicate, as v1 companions require v1 of the SDK. The packages concerned are `@anthropic-ai/aws-sdk`, `@anthropic-ai/bedrock-sdk`, `@anthropic-ai/foundry-sdk`, `@anthropic-ai/google-cloud-sdk`, and `@anthropic-ai/vertex-sdk`. On Amazon Bedrock, `2026-10-21` is limited to Claude 4.7 and later models.